Nadia administers servers for a publishing house. A colleague's document-translation agent, built on the Claude Agent SDK, runs directly on a shared machine, where it leaves files behind and has no limit on what it consumes.

Running the SDK inside a sandboxed container addresses this. The SDK spawns a `claude` CLI subprocess that owns a shell and a working directory, and container-based sandboxing gives it process isolation, resource limits, network control, and an ephemeral filesystem.

Her first decision is who runs the sandbox. A sandbox-as-a-service provider operates the infrastructure for her. Self-hosted options, such as Docker, gVisor, and Firecracker, give her software to run on her own. If Nadia would prefer not to operate more infrastructure, a service provider matches that; if she wants it on machines she manages, she picks a self-hosted option.